A `memory_store` in Claude Managed Agents is a named container for agent memories. Its scope is a workspace. The Claude API exposes it through a beta interface: the endpoint `GET /v1/memory_stores/{memory_store_id}` retrieves one, and the object that comes back has `type` set to `"memory_store"`. Store IDs have the form `memstore_...`.